**The web search tool schema and its required fields**

The web search schema is the object that enables Claude's built-in web search tool. The Claude Academy course "Claude with Google Cloud's Vertex AI" lists three required fields for it: `type`, `name` and `max_uses`. The `type` is `web_search_20250305`, the `name` is `web_search`, and `max_uses` is a number that caps how many searches Claude can perform. In Python, the course writes it as a dictionary:

```python
web_search_schema = {
    "type": "web_search_20250305",
    "name": "web_search",
    "max_uses": 5
}
```